**Why is `git_commit_id` sometimes a short hash in my Claude Code telemetry?**

The length depends on where the commit sits. With `OTEL_LOG_TOOL_DETAILS=1` set, a `git commit` that succeeds in the Bash tool adds `git_commit_id` and `git_branch` to `tool_parameters`, the JSON string of tool-specific parameters on the `claude_code.tool_result` OpenTelemetry event. You get the full commit SHA in `git_commit_id` when the commit is the HEAD of the session's working directory. In any other case the value is git's abbreviated SHA. The companion field `git_branch` names the branch the commit was made on, and Claude Code leaves it out on a detached HEAD.